Leasing, maintenance, accounting, and communications are the four areas of AppFolio work across which Claude can drive actions, according to a connector listing in the Claude marketplace. A user whose task falls in one of those areas can have Claude act on it in AppFolio. The connector that the listing describes is AppFolio Realm-X.